**Is `upcoming_runs_at` a promise of when my agent starts?**

It isn't. On a Claude Managed Agents scheduled deployment (beta), `schedule.upcoming_runs_at` reflects the exact schedule you configured, which makes it useful for confirming that the cron expression parsed correctly. The actual firing is jittered, meaning offset in time to distribute load. The jitter is up to 15% of the interval between runs, floored at 5 seconds and capped at 9 minutes.

For a deployment that runs every 20 minutes, 15% of the interval is 3 minutes. For a weekly one, 15% would be more than a day, so the 9-minute cap applies. Treat the listed timestamps as nominal times.